# Team policy memo: halt or hand back when a tool fails

**Applies to:** our Python and TypeScript agents on the Claude SDK tool runner (beta), which runs tools and returns their results to Claude.

**Default.** A thrown exception is caught by the runner and goes to Claude as a tool result with `is_error: true`, so Claude can respond appropriately. The result carries the exception's message without the full stack trace, and Python adds the exception type. Search and lookup agents keep this default.

**Halt.** Agents whose later steps depend on an earlier write must stop at the first failure. Check results inside the loop, before the runner sends them.

Python, where the response is a dict shaped `{"role": "user", "content": [...]}`:

```python
for message in runner:
    tool_response = None
    if message.stop_reason == "tool_use":
        tool_response = runner.generate_tool_call_response()
    if tool_response is not None:
        for block in tool_response["content"]:
            if block.get("is_error"):
                raise RuntimeError(f"Tool failed: {json.dumps(block['content'])}")
```

TypeScript:

```typescript
for await (const message of runner) {
  const toolResultMessage =
    message.stop_reason === "tool_use" ? await runner.generateToolResponse() : null;
  if (toolResultMessage && typeof toolResultMessage.content !== "string") {
    for (const block of toolResultMessage.content) {
      if (block.type === "tool_result" && block.is_error) {
        throw new Error(`Tool failed: ${JSON.stringify(block.content)}`);
      }
    }
  }
}
```

Reviewers should confirm the guards. Both versions fetch results only on a `tool_use` stop reason. Python then tests for `None`. TypeScript tests that the message exists, that its content isn't a string, and that the block is a `tool_result`.

**Observe.** An agent that needs a record of failures but no halt uses the same loop with one line changed. Log the error in place of `raise` in Python, or call `console.error` in place of `throw` in TypeScript. The loop then continues, and Claude handles the error.